For a study of rural access to care, Tomás needs to count more than doctors. He also wants nurses, therapists, clinics and pharmacies, and he has been stitching together a separate list for each group.

Claude's NPI Registry connector covers both people and facilities in one registry. It searches the US registry of National Provider Identifiers (NPIs), the CMS National Plan and Provider Enumeration System (NPPES), which contains millions of entries of two kinds. NPI-1 records are individual providers, and NPI-2 records are organizations. Together they include physicians, nurses, therapists, hospitals, clinics and pharmacies. Once the connector is connected, Tomás can ask Claude for individuals with a prompt such as "Search for nurse practitioners in ZIP code 90210" and for organizations with one such as "Find all general acute care hospitals in New York", changing the places to match his study area.